Readers who want to see the full working behind a check of a paper's statistics can ask for it in spreadsheet form. Step-by-step calculations go on one sheet per analysis, and the issues to understand before relying on the study are gathered on a summary sheet. Claude in Claude.ai produces this as an Excel audit workbook. Design features such as frozen headers, filtered columns, explanatory notes and professional formatting can be specified in the prompt.